Mei notices something odd while building a notes dashboard on AWS: fetching a single stored note returns its text, but saving a change to the same note returns everything except the text.

This is the `view` query parameter of the beta memory store API on Amazon Bedrock at work. It decides whether a `memory` (a text document in a memory store) or a `memory_version` in the response includes its `content`. The parameter is optional, and its default depends on the operation: `full` on retrieve operations, and `basic` on list, create and update operations. To get the text back from an update, Mei asks for it explicitly:

```
POST /anthropic/v1/memory_stores/{memory_store_id}/memories/{memory_id}?view=full
```

If she later applies `full` to a list operation, each page holds at most 20 items.